PubMed, bioRxiv, Clinical Trials, and ChEMBL are the connectors listed by some of the plugins in Claude Science, the set of science plugins in Claude. A connector lets Claude use an outside service. The one named Clinical Trials is the connector for ClinicalTrials.gov. Only some Claude Science plugins list connectors; not every plugin does.